A platform engineer at a logistics firm keeps her Anthropic organization's setup in Terraform. She wants her configuration to look up the details of one existing collection of Plugins, and all she has is its ID. The Anthropic Terraform provider, which is in public beta, includes a data source for this: `anthropic_beta_plugin_marketplace`, which reads a single plugin marketplace. Its only required argument is `marketplace_id`, a string that begins with the prefix `marketplace_`.

```hcl
data "anthropic_beta_plugin_marketplace" "team" {
  marketplace_id = var.marketplace_id
}
```

Her configuration must use `source = "anthropics/anthropic"`, the only official source address, and `terraform init` then installs the provider from the Terraform Registry. The address matters because a provider runs with access to Anthropic credentials, and one installed from any other address could read them. As beta software, it may receive breaking changes.